**Continuous evaluation of Claude content moderation**

"Continuously evaluate and improve" is a production best practice for content moderation built on the Claude API. The system's performance is assessed regularly using metrics such as precision (the share of flagged messages that truly violate policy) and recall (the share of violating messages that get flagged). The resulting data then drives iterative refinement of three things: the moderation prompts sent to Claude, the keywords, and the assessment criteria.